**What exactly does "Members with usage" count? Does someone have to actually chat with Claude to be included?**

No conversation is required. The **Members with usage** tile, on the Analytics **Breakdown** tab (beta) of the Claude government organization admin portal, counts members with any usage, and that includes people who only opened Claude Desktop. The tile counts up to 10,000 members. If you want the number of people Claude actually responded to, use the **Active users** section of the **Analytics** page instead. It treats a user as active only if Claude answered them at least once in the period, so it leaves out members who merely opened Claude Desktop.